The model came out of Fusion with a clean integrity check, and its dimensions matched the customer's drawing. A sales manager, pressed to get the quote out, asks why it still isn't marked as approved when nothing looks wrong.

In Anthropic's claude-for-manufacturing plugin, the geometry estimate contract settles this. The geometry estimate is the plant's internal reading of a drawing, which the `rfq-to-quote` skill emits at its design step. The contract says of `approval.status`: "The skill emits `draft`, always." The skill that built the model never marks its own work confirmed. Only the estimator changes the status, to `confirmed` or `declined`, at Gate 3, the estimator's review.

The reason is pricing. The `quote-build` skill derives hours after Gate 3, because hours from a model nobody has confirmed are "a guess with a decimal point." The sales manager's next step is to get the estimator's ruling.